# How to trace a vault's history with the Compliance API

On the Claude API platform, a vault is a workspace-scoped container for the credentials that agents use to access external tools. The activity feed at `GET /v1/compliance/activities` records what happens to vaults and their contents, so you can rebuild a timeline.

**1. Find the creation.** Filter for the activity written when a vault is created:

```http
GET /v1/compliance/activities?activity_types[]=platform_vault_created
```

Note the `vault_id`, which looks like "vlt_01HX...". A `workspace_id` may be present as well, but it is optional and can be null.

**2. Collect the credential events.** Three activity types cover a credential's arrival and departure:

- `platform_vault_credential_created`: a credential was added to a vault.
- `platform_vault_credential_archived`: a credential was archived.
- `platform_vault_credential_deleted`: a credential was permanently deleted.

**3. Group them by vault.** The created and archived activities name the credential in `credential_id` (for example "vcrd_01HX...") and the vault it belongs to in `vault_id`, and they can include an optional `workspace_id`. Keep those whose `vault_id` matches the value from step 1.

**4. Check whether the vault was archived.** A `platform_vault_archived` activity means that the vault was archived and that the credentials stored in it were archived along with it. Mark those credentials as archived in your timeline. The activity carries the `vault_id` and an optional `workspace_id`, the tagged ID of the workspace that the vault belongs to.

**5. Read every page.** A page can contain fewer than `limit` activities while `has_more` is `true`, so continue until `has_more` is `false`.